# Reading gateway errors in Claude Desktop on 3P

When Claude Desktop on third-party (3P) fails to work with an LLM gateway, diagnosis begins with the message that the app displays. Gateway errors fall into five groups: sign-in, certificate, model picker, context window and Auto mode. Sign-in and certificate errors both show how closely the wording points to the cause.

## A sign-in example

The sign-in page may show `This server isn’t set up for sign-in`. The matching line in `main.log`, in the app's logs directory, is:

```text
gateway SSO: server does not advertise device_authorization_endpoint
```

The wording seems to blame the server, but the cause is in the app's configuration. Claude Desktop was unable to read `inferenceGatewayOidc`, one of its single sign-on configuration keys. Without that value it fell back to treating the gateway itself as the sign-in server.

## A certificate example

Certificate errors have two origins: the chain of TLS certificates behind the gateway's address, or a client certificate that is missing. This message belongs to the first kind, and it makes sessions in the Claude tab fail:

```text
SSL certificate verification failed (UNABLE_TO_VERIFY_LEAF_SIGNATURE)
```

It means that Claude Code could not locate the certificate authority (CA) that issued the gateway's certificate. The message alone doesn't settle why. The gateway may be leaving its intermediate certificate out of what it sends, or the certificate may come from a private CA that the device doesn't trust. Both situations produce the same text.